The reconciliation use case in Anthropic's guide "The AI Investment Firm" splits the job between an agent and code. A scheduled agent pulls files from prime brokers, administrators, exchanges and custodians, or pulls on-chain balances. Code then matches the positions, trades and cash. The guide files this under middle-office operations with the title "Reconciling positions and investigating breaks", where a break is an item that does not match.